The time, tokens, subagent count and model used by the survey build step of Anthropic's Claude Code Migration Kit are recorded in a single timestamped, tab-separated line. The prompt `prompts/05-survey-build.md` gives this sample row, noting that the step number and values vary but the format does not:

```
3	2026-06-11T14:02Z	21	2035336	35	claude-sonnet-4-6
```

No `key=` prefixes are allowed, and any value that is unavailable is written as `unknown`. Claude appends the line to `migration/cost-log.tsv`, first creating that file with the header `step\ttimestamp\twall_clock_min\ttokens\tsubagents\tmodel` when it does not exist.